Some team members need to look at workspace resources in Claude Models on Google Cloud (Anthropic managed) without being able to modify anything. Read-only access of this kind consists of all the `get` and `list` permissions on workspace resources. The predefined IAM role that bundles them is Claude Viewer, with the ID `roles/claude.viewer`, and you grant it on the Google Cloud project.